**Transcripts that stay until someone deletes them**

Each session in Claude Managed Agents, a beta feature, holds state, and deleting the transcript is what ends its persistence. Until that deletion happens, the transcript is retained. Managed Agents is classed as not eligible for zero data retention (ZDR). Only one arrangement falls outside that classification, which is self-hosted Managed Agents operating under Legacy ZDR.